The contract draft for a bookstore chain's reading-recommendation bot promises that the bot's vendor will "handle all safety follow-ups with Anthropic." The chain keeps its Claude safety data in its own bucket, and the vendor's developer is asked whether the promise can be kept.

It can't. With a customer-held bucket under Enterprise Frontier Safeguards (EFS) on Claude Platform, a Safety Case, which has a 7-day response period, is the customer's to notice and answer. Anthropic doesn't notify the chain, and the vendor can't respond on its behalf.

The vendor tells the chain to do two things: set up alerts for new files in its bucket, and answer each Safety Case with a response file. On Google Cloud Storage, that happens in the customer's own folders. If the chain needs more time on a case, it tells the vendor before the 7 days end.